**`$schemaVersion`**

`$schemaVersion` is an optional integer field in a Claude Desktop bootstrap response, the JSON configuration returned by an organization's bootstrap server. It marks the wire format: `2` is the nested format (bootstrap-config-v2, which the app's own JSON export writes), and `1` is the flat format (bootstrap-config-v1). When the field is omitted, the client infers the version from the document shape: 2 if any cluster key is present, otherwise 1. This response declares the flat format:

```json
{
  "$schemaVersion": 1,
  "inferenceProvider": "gateway",
  "inferenceGatewayBaseUrl": "https://llm-gateway.example.corp"
}
```